**Entry fields in List Telemetry Destination Workspaces**

List Telemetry Destination Workspaces, a beta Claude API endpoint that reads a telemetry destination's workspace list, has an example 200 response in which each `data` entry shows four fields: the timestamp `created_at`, then `telemetry_destination_id`, `type` with the value `"telemetry_destination_workspace"`, and `workspace_id`.

```json
{
  "data": [
    {
      "created_at": "2019-12-27T18:11:19.117Z",
      "telemetry_destination_id": "telemetry_destination_id",
      "type": "telemetry_destination_workspace",
      "workspace_id": "workspace_id"
    }
  ],
  "next_page": "next_page"
}
```